Default `effort` is not one value shared by all Claude models; it differs from model to model. A Claude API request that sets no `effort` runs at the default of whichever model it names. After a model change, that same request can therefore run one level higher or one level lower than before. The default for each model should be read from current documentation or the live Models API, since per-model defaults change across releases.